A partner needs 1,000 certified practitioners to qualify for the highest tier of the Claude Partner Network, according to Anthropic's announcement of October 21, 2026. That tier is called Global Premier Partner. HCLTech took the title on joining the network, as part of a partnership with Anthropic to build agentic solutions on Claude for its clients.